**Undoing the AppArmor change made for Claude Code's sandbox**

As long as the bubblewrap profile you added for Claude Code's Bash sandboxing is installed on Ubuntu, programs other than Claude Code can use bubblewrap to bypass the user namespace restriction. Reversing the setup means deleting that profile, bringing back Ubuntu's own one if it was disabled, and restarting the computer. The first two parts happen together in this command, and the computer restart follows it:

```bash
sudo rm -f /etc/apparmor.d/bwrap /etc/apparmor.d/disable/bwrap-userns-restrict
```